# Briefing: How Far to Trust Dates in the Entity Compliance Tracker

**Subject.** The entity-compliance skill in the corporate-legal plugin of Anthropic's claude-for-legal repository tracks corporate filing deadlines in `~/.claude/plugins/config/claude-for-legal/corporate-legal/entities/compliance-tracker.yaml`.

**Standing warning.** The file states its own limits in its header:

```yaml
# Disclaimer: deadlines are reference only — confirm with registered agent or Secretary of State
```

**Why the warning exists.** According to the skill, state filing schedules change in three ways: some states switch between fixed dates and anniversary-based schedules, fee structures get revised, and filing categories get reclassified. Its instruction to Claude is "Do not rely on a cached schedule." Each entity's current schedule is to be confirmed with the registered agent or the relevant Secretary of State. The tracker records the dates that are confirmed, and they should be updated when the registered agent sends reminders.

**How uncertainty is shown.** Three of the four filing statuses describe a position relative to a deadline. A `current` filing has been made for the current period and has nothing due within 90 days, a `due_soon` filing falls due within 90 days, and an `overdue` filing is past its due date with no filed date recorded. The fourth, `unknown`, marks an entry that has no information and needs manual confirmation. Because `overdue` is defined by the absence of a recorded filing date, it reflects what the tracker contains.

**A dependency to check.** Anniversary-based deadlines are calculated from the entity's `formation_date`, a field that may be null. For an entity with no formation date on file, such a filing is set to `unknown` and flagged for confirmation.